Among Mythos models, Amazon Bedrock (bedrock-runtime) lists versions 5.2 and 5.1 for the browser use tool (`browser_toolset_20260801` in the Messages API). Claude Platform on AWS lists no Mythos model for it, and neither does Microsoft Foundry (hosted on Azure). One Mythos version that supports the tool on the Claude API is thus absent from all three of these platforms: Claude Mythos 5.